# Reference Sheet: The Six commerce-builder Skills

commerce-builder, a Claude Code plugin in the anthropics/commerce-agents repository, ships six skills. Each holds the rules for one area of building a shopping agent (embedded in a business's app for customers) or a merchant agent (used by staff for the back office).

**`commerce-architecture`** sets rules on three matters: one model per conversation, the backend interface, and the layer in which a rule belongs. The layers it names are the tool description, the prompt and the skill.

**`commerce-prompt-caching`** deals with keeping the static prompt and the tool list byte-stable, meaning unchanged byte for byte, and with checking that requests hit the cache.

**`commerce-ui-tools`** governs presentation tools, server-side enrichment, the event stream, and the work of adding a component.

**`commerce-trust-safety`** has the longest list of topics: fencing, provenance and caps, identity, gate state, memory writes, and adversarial cases.

**`commerce-evals`** concerns evaluation. Its rules address the case shape, the scorers, hostile fixtures and the run pattern.

**`commerce-merchant-operations`** covers staged changes, guardrails, host approval, metrics taken from tool results, and marketplace scoping. In the commerce-agents repository, every merchant write is staged until a person approves it.

Hostile input appears in two of these lists. Adversarial cases fall under `commerce-trust-safety`, while hostile fixtures fall under `commerce-evals`. Tools appear in four: tool descriptions in `commerce-architecture`, the tool list in `commerce-prompt-caching`, presentation tools in `commerce-ui-tools`, and tool results in `commerce-merchant-operations`.